**What the number 256 means for Claude Sonnet 5.6 tools**

256 is how many strict tools one request to Claude Sonnet 5.6 can carry. The matching figure for Claude Sonnet 5.5 is 20. An application that had to keep its strict tools to 20 per request on the older model has room for many more after it migrates. Both figures count tools that are defined with strict tool use, and they fall under the schema complexity limits, which Claude Sonnet 5.6 raises.